`anthropic_beta_skill`, the Anthropic Terraform provider's beta resource for Claude skills, reacts differently to two kinds of edit. When a file in the skill changes, the resource publishes a new version of that skill. When the `name` in `SKILL.md` changes together with the skill's directory, the resource replaces the skill. In the file below, rewording the last line is the first kind of edit, and renaming `sql-style` in both `path` and `name` is the second.

```terraform
file {
  path    = "sql-style/SKILL.md"
  content = <<-EOT
    ---
    name: sql-style
    description: Write SQL that follows the team's house style.
    ---

    Lowercase keywords, one clause per line, CTEs over nested subqueries.
  EOT
}
```